Diego maintains a mobile game and keeps several mod-drawn panels open in Claude Code while he debugs. He wants one quick shortcut to flip between them, but no key he tries does it.

The actions exist, yet they have no default keys. `pane:next` shows the next open pane and `pane:previous` shows the previous one. Both apply in the `Global` context, the one that covers the whole app, while more than one pane is open. The binding therefore goes in a `Global` block and not a `Pane` block.

Running `/keybindings` creates or opens `~/.claude/keybindings.json`, where Diego adds two chords (keystrokes separated by a space):

```json
{
  "bindings": [
    {
      "context": "Global",
      "bindings": {
        "ctrl+x n": "pane:next",
        "ctrl+x p": "pane:previous"
      }
    }
  ]
}
```

Claude Code detects the saved change and applies it without a restart.